**Q: If I log `origin.body` for peer messages in the TypeScript Agent SDK, do I have everything Claude read?**

Not necessarily. On a `peer` origin, `body` is only the text between the `<cross-session-message>` or `<agent-message>` tags in the message text, `message.content`. That message text can also include notes added by Claude Code or the desktop app, so Claude can read more than `body` contains.

The field requires Claude Code v2.1.205 or later and can be absent. When it is missing and you need to display the message, render the message text as plain text, with its tags and any notes. Before Claude Code v2.1.299, do that for every peer message, since a merged turn's `body` contains only the first message.